Agent activity kept scrolling past in a public library's admin console after the reviewer had announced that it was out of rounds. The developer, whose agent compiles a summer reading guide, filed it as a bug.

This is expected in Claude Managed Agents (beta, `managed-agents-2026-04-01`). The guide is an outcome: the agent iterates, and a separate grader scores each version against a rubric, up to `max_iterations` (default 3, maximum 20). Once a `span.outcome_evaluation_end` event reports `max_iterations_reached`, the grader runs no further cycles. The agent, however, may make one final revision, and only after that does the session become `idle`.

Two changes suit the console. It can display "finishing up" between that result and `idle`, and it should collect the guide only once the session is idle. Any such last revision gets no grader pass, so a librarian may want to read it.